RULEBOOK.md, the translation rulebook template in the Claude Code Migration Kit, takes its shape from a real document. It is a generalization of Bun's PORTING.md, the 576-line rulebook written for Bun's port from Zig to Rust. The template links to PORTING.md and cites it as a filled-in example at production scale, for teams that want to see what a completed rulebook looks like.